**Looking up a single flagged-message case in the Claude API**

When Anthropic flags some of an organization's messages and sends them to the organization for review, they arrive as a review case with an ID of the form `rvc_...`. An organization that holds such an ID and wants the record for exactly that case sends a GET request to `/v1/compliance/review/cases/{case_id}`, replacing `{case_id}` with the ID. The Claude API calls this beta operation Get Review Case, and each request to it reads one case.